A courier dispatch service written in TypeScript streams Claude's tool calls, and a long job sometimes dies with an exception that no tool threw.

In the Claude TypeScript SDK's beta tool runner, tool-input JSON that cannot be parsed at all rejects the `for await` loop. The fix is to wrap the loop, rethrow `Anthropic.APIError`, and re-issue the turn with a cap on consecutive failures. A consumed runner cannot be iterated again, so the retry builds a new one from `runner.params`. That object holds the conversation so far, so completed tool calls are not re-run.

```typescript
let runner = client.beta.messages.toolRunner({
  model: "claude-opus-5-6",
  max_tokens: 64000,
  tools: [assignDriver],
  messages: [{ role: "user", content: "Assign today's parcels" }],
  stream: true,
});

for (let attempt = 0; ; attempt++) {
  try {
    for await (const messageStream of runner) {
      const message = await messageStream.finalMessage();
      attempt = 0; // turn completed; check message.stop_reason here
    }
    break;
  } catch (err) {
    if (err instanceof Anthropic.APIError || attempt >= 2) throw err;
    runner = client.beta.messages.toolRunner({ ...runner.params });
  }
}
```